`CLAUDE_CODE_PROCESS_WRAPPER` is the right choice in Claude Code when the processes Claude Code starts from its own binary, such as the background service and agent view sessions, must go through a corporate launcher. It needs v2.1.208 or later and is ignored on Windows. `CLAUDE_CODE_SHELL_PREFIX` is the right choice when the thing to wrap is a shell command Claude runs for the user: a Bash tool call, a hook, or the command that starts a stdio MCP server. Each variable needs a script written for its own calling convention.